# How to work through a 429 during a heavy Claude Code run

These steps apply when Claude Code starts refusing requests during high-volume work such as a scripted run or a job with many parallel subagents.

**Step 1: Read which error appeared.** The text `API Error: Server is temporarily limiting requests (not your usage limit)` is a brief API throttle that has nothing to do with your plan quota. Claude Code labels it this way because the response lacks the unified quota headers found on a real limit response. Wait a little, try again, and check status.claude.com if it persists. Continue with the steps below when the text begins `API Error: Request rejected (429)`, which means your API provider, gateway or proxy is limiting requests.

**Step 2: Note where to check service health.** In `Request rejected (429) · this may be a temporary capacity issue. If it persists, check https://status.claude.com.`, the last sentence varies. A custom `ANTHROPIC_BASE_URL` puts the gateway host there. Amazon Bedrock, Google Cloud's Agent Platform and Microsoft Foundry configurations put that provider's service status there.

**Step 3: Verify the credential.** Run `/status` and confirm that the active credential is the one you intended. A leftover `ANTHROPIC_API_KEY` in your environment can send requests through a low-tier key when you expected your subscription.

**Step 4: Check the limits.** Open your provider's console, look at the active limits, and request a higher tier if you need one.

**Step 5: Lower the concurrency.** Avoid running many subagents in parallel. For high-volume scripted runs, switch to a smaller model with `/model`.